# Worked example: labelling speakers in a Zoom webinar with RTMS

Suppose a developer builds an app that receives a webinar's audio through Zoom RTMS, Zoom's media-streaming interface, and shows who is talking. Four problems come up during testing, and each has an entry in the RTMS troubleshooting guide of the partner-built Zoom plugin in Anthropic's knowledge-work-plugins repository.

The first test runs in a practice session and nothing arrives. According to the guide, RTMS support for practice sessions is undocumented, and events are expected when the webinar goes live to attendees. The developer also drops a planned feature for audience questions, since RTMS exposes neither Q&A nor Polls data.

In a live webinar, the app looks for attendee streams and finds none. Attendees are view-only, and their individual streams may not be available. Only panelist audio and video are confirmed, so the app is redesigned around panelists.

Audio now flows, but `onAudioData` metadata has no userId for the speaker. The cause is AUDIO_MIXED_STREAM, which merges everyone's audio. The developer adds an active-speaker handler:

```javascript
client.onActiveSpeakerEvent((timestamp, userId, userName) => {
  console.log(`Current speaker: ${userName}`);
});
```

The alternative would have been AUDIO_MULTI_STREAMS, enabled with `client.setAudioParams({ dataOpt: 2 })`, which delivers a stream per participant.

Finally, the developer tries to show a panelist's camera. `PARTICIPANT_VIDEO_ON` fires, yet no frames appear. This event and `PARTICIPANT_VIDEO_OFF` are availability notices about cameras, and they leave the data socket where it was. Frames require an explicit `VIDEO_SUBSCRIPTION_REQ` for the chosen `user_id`.